**Why not just multiply my Claude Sonnet 4.6 counts by 1.3?**

*Everyone says Fable and Mythos use 30% more tokens.*

Treat that figure as a ballpark. On Claude Fable 5, 5.1 and 5.2 and Claude Mythos 5, 5.1 and 5.2, prompts count roughly 30 percent higher than on models before Claude Opus 4.7, but the true increase depends on your content. To get your own number, run one request through the token counting endpoint twice, first with your current model and then with the target. In Python:

```python
import anthropic

client = anthropic.Anthropic()

for model in ["claude-sonnet-4-6", "claude-fable-5-2"]:
    response = client.messages.count_tokens(
        model=model,
        system="You are a scientist",
        messages=[{"role": "user", "content": "Hello, Claude"}],
    )
    print(model, response.json())
```

Substitute a representative prompt from your workload, then compare the two `input_tokens` values.